The Models API is the part of the Claude API that supplies information about models. It has three uses: querying which models are available, validating a model ID, and resolving a model alias to its canonical model ID. The Models API has been available without a beta header since December 17, 2024.